Python's `print()` produces nothing visible in CloudWatch for the archived riv2025-long-horizon-coding-agent-demo, according to the pitfalls listed in its CLAUDE.md. The reason given is that OTEL auto-instrumentation, which carries the agent's output into the CloudWatch logs, captures only what comes from the Python `logging` module. The project's advice is to write anything that needs to be seen with `logger.info()` instead.